AI Fluency for K-12 Educators, a Claude Academy course, offers four example steps an educator might commit to for keeping their AI values alive. They are following trusted researchers or educator voices, revisiting district guidance each semester, debriefing AI use with colleagues, and testing new tools only in low-risk contexts first. The educator needs to add just one concrete step for the year.